Does giving Claude a function of your own carry a fee per call? The developer of a concert-discovery app asks this while adding two abilities: checking seat availability through the app's own code, and looking up tour news online.

A tool use request on the Claude API is priced on three things. The first is total input tokens sent to the model, including those in the `tools` parameter. The second is the output tokens generated. The third applies only to server-side tools, which can incur additional usage-based charges.

The seat check is a client-side tool, so it is priced the same as any other Claude API request, on input and output tokens alone. The news lookup uses web search, a server-side tool that charges per search performed: $10 USD per 1,000 searches on the Claude API, on top of token costs.